For a Zoom Meeting SDK problem on the web, the developer is asked for three extra details: the browser and operating system, any console errors, and whether a corporate proxy or adblock is present. These come on top of two general requests, namely the minimal steps that reproduce the failure and the SDK logs. All of this makes up the closing step of "Meeting SDK Triage Intake (What to Ask First)" in the partner-built Zoom plugin for Claude.